**Q: I've used `@` to reference files in Claude Code commands, and I figured the path after it has to be hardcoded in the command file. True?**

It doesn't have to be. In a Claude Code slash command, the `@` file reference syntax can be combined with a positional argument, so `@$1` references the file passed as the first argument. Two examples in the plugin-dev plugin's command-development skill (anthropics/claude-plugins-official) do this. The `/document` command has the line:

```
Generate comprehensive documentation for @$1
```

and is run as `/document src/api/users.ts`. The `/compare-files` command references two files:

```
Compare @$1 with @$2
```

and is run as `/compare-files src/old-api.ts src/new-api.ts`. Their `argument-hint` fields, `[source-file]` and `[file1] [file2]`, name the expected arguments.